Tomás built a directory of Model Context Protocol (MCP) servers that queries the MCP Registry live whenever a visitor opens a page. Any time the registry is unreachable, his directory goes blank.

His directory is an aggregator, meaning a downstream consumer of the MCP Registry, and aggregators are expected to keep their own copy of the data. The registry offers an unauthenticated, read-only REST API at the base URL `https://registry.modelcontextprotocol.io` for populating such data stores, and it does not provide uptime or data durability guarantees.

The fix is a background job that scrapes the API on a regular but infrequent schedule, for example once per hour, and writes the results to a database that Tomás controls. His pages then read from that database. The job needs no credentials. The registry is in preview, so breaking changes or data resets may occur before general availability.